An organization whose developers sign in to Claude Code with in-app Entra ID sign-in and the `device-code` flow needs one setting in its Entra app registration: under **Authentication**, **Allow public client flows** has to be **Yes**, since the flow depends on it. Switching it to **Yes** is the remedy when developers report the Claude Code message `Microsoft Entra ID refused the sign-in (AADSTS7000218)`.